Status updates driven by events, rather than optimistic assumptions in the UI, are one of three remedies for inconsistent media controls in a Zoom Video SDK Flutter app. The other two are checking the permission states (camera, mic, and storage where needed) and checking again whether helpers are available once a session has reconnected. All three are listed under "Media controls appear inconsistent" in the Flutter troubleshooting guide of the Zoom plugin for Claude.